**Q: My understanding is that telling an agent what not to do isn't real enforcement. Do I have that right?**

A: Yes. Anthropic's "Zero Trust for AI Agents" guide draws that distinction: telling an agent "Don't do this" is one thing, and prohibiting the action through permissions is another. You need to be able to implement the rules at a granular enforcement level.

Documentation still matters. The guide says permitted and denied actions should be written down rather than left implicit. In its example, an agent permitted to read customer records, summarize information and draft responses has clear boundaries, while an agent with vague permission to "help with customer service" does not.